Whether a target service account must belong to the workspace of its minted OAuth token depends on how the Claude API federation rule (`BetaFederationRule`, beta) was enabled. Membership in the default workspace is implicit, so the service account already satisfies the condition there. No membership is enforced for a rule whose sole binding is the legacy `workspace_id`. The membership requirement holds when the rule is enabled via `workspace_ids` or via `applies_to_all_workspaces`.